**Tabular review compared with issue extraction, and two ways of scoping it**

The `tabular-review` skill in Anthropic's `corporate-legal` plugin (repository `anthropics/claude-for-legal`) defines itself partly by contrast with the `diligence-issue-extraction` skill.

| | `diligence-issue-extraction` | `tabular-review` |
|---|---|---|
| Kind of work | Issue spotting | Consistent answers across a batch |
| In the words of `tabular-review` | "finds the 30 problems hiding in 2,000 documents" | "answers the same 15 questions about all 2,000 documents" |

Neither is presented as better. The `tabular-review` skill calls both legitimate on the ground that they answer different questions.

The wording of a request signals which job is wanted. According to its description, `tabular-review` is the one to use when a user says "review grid", "build a grid", "tabular review", "batch review", "give me a spreadsheet of" or "extract these fields from these contracts". Pointing at a folder of documents and asking to compare them is another cue. The direct invocation is `/corporate-legal:tabular-review`.

A second contrast concerns the context in which the review runs, which depends on the `## Matter workspaces` setting in the practice-level CLAUDE.md.

| Setting | What the skill has Claude do |
|---|---|
| Disabled (default for in-house users) | Use practice-level context |
| Enabled, no active matter | Ask the user to run `/corporate-legal:matter-workspace switch <slug>` or say `practice-level` |
| Enabled, matter active | Load the matter's `matter.md` and write outputs to `~/.claude/plugins/config/claude-for-legal/corporate-legal/matters/<matter-slug>/` |

With workspaces enabled, Claude is told never to read the files of another matter unless `Cross-matter context` is `on`.